A gardening advice app leans on several Claude abilities at once: looking at leaf photos, reasoning through a diagnosis, and returning a tidy care plan. Its developer wants an automated test that fails whenever the configured model lacks one of them.

The Claude Models API reports each ability under a model's `capabilities`. In the Python SDK, with `caps` standing for `m.capabilities`, four of the available checks look like this:

```python
m = client.models.retrieve("claude-opus-4-8")

if caps := m.capabilities:
    caps.image_input.supported               # vision
    caps.thinking.types.adaptive.supported   # adaptive thinking
    caps.structured_outputs.supported
    caps.context_management.supported
```

Vision goes by the name `image_input`. Adaptive thinking sits deeper than the others, under `thinking.types.adaptive`. Structured outputs and context management each have a top-level entry. Every path ends in `.supported`, and the `if` guard is there because `capabilities` can be `None`; the test should decide how to treat that case.